**Limits for a design system added from a folder**

A design system (brand files that Claude follows in designs and slides) added from a folder in Claude Desktop on third-party (3P) has these limits:

- It can hold up to 4,080 files, or 1,024 files before Claude Desktop 20.10192.0.
- It can total up to 256 MB.
- Any file larger than 20 MB is skipped.

Location can be restricted too. Where the `allowedWorkspaceFolders` setting is in use, the design system folder must be inside one of the folders that the setting allows.